Stop sequences have no counterpart in Apple's Foundation Models provider protocol. For that reason they cannot be set through Claude for Foundation Models, Anthropic's beta Swift package that lets `LanguageModelSession` drive Claude. The package exposes only the Messages API capabilities that Apple's protocol can express, so neither `respond(to:)` nor `streamResponse(to:)` can be paired with a stop sequence when Claude is the session's model.